`slch_` is the prefix of a channel's `id` in the Claude Tag API (beta, Claude Enterprise only), as in this excerpt of a `slack_channel` object:

```json
{
  "type": "slack_channel",
  "id": "slch_011CZkZmRt4vNq8sHbYw2KdX",
  "slack": {
    "workspace_id": "T01ABCD2EFG",
    "channel_id": "C05HJKL6MNP"
  }
}
```

Requests that change settings for Claude Tag, which is Claude working as a teammate in Slack, take this `id`. Slack's own channel ID, shown under `slack.channel_id`, is not the one to send for that purpose.